**Q: On Windows, my `.sh` hook in a Claude Desktop Code session isn't running, and the tool call it guards is getting blocked. I also have some PowerShell hooks. What changed?**

Claude Desktop v20.24353.0, released on 2027-01-05, changed hooks on Windows so that a hook that is a `.sh` file needed Git Bash. Without Git Bash, that hook doesn't run, and if it is a `PreToolUse` hook, it blocks its tool call. That matches what you're seeing.

Installing Git Bash supplies what the `.sh` hook needs, but handle your PowerShell hooks first. Before you install it, set `shell` to `powershell` on every hook written for PowerShell. If you skip that step, those hooks can stop blocking.